**Why a CLI-mode MCP Inspector container shows as healthy**

A container running the MCP Inspector with `--cli` or `--tui` has no web server to answer a probe, yet it still reports healthy while the command runs. The probe reads the container's arguments and detects those two modes. In web mode it behaves differently: it contacts the web UI at the address bound by `HOST`, switching to `https` if `INSPECTOR_TLS_KEY_PATH` and `INSPECTOR_TLS_CERT_PATH` are set. This logic is the `HEALTHCHECK` built into the Inspector's Docker image.